The product manager of a sales coaching tool asks her developer two questions before he starts: will people on a Zoom call see the company's assistant in the list of attendees, and what credentials does it need?

The Zoom plugin's Meeting SDK Bot (Linux) guide compares two kinds of bot, and the answers depend on which one is built. A Meeting SDK bot is a visible participant. It authenticates with two things: a JWT, generated from the SDK key and secret, and an OBF token, which lets it join "on behalf of" a user.

An RTMS bot, according to the guide, is invisible and operates as a read-only service. Its authentication is a REST API trigger plus a webhook. An assistant that should appear in the participant list therefore needs the Meeting SDK route, with both the JWT and the OBF token.